**Screen Recording granted, but Claude Code still asks**

Granting Screen Recording on a Mac doesn't always take effect right away, as macOS may need Claude Code restarted first. Until then, the permissions prompt for computer use, the CLI feature that lets Claude view and control apps, can show up repeatedly. The first step is a full quit of Claude Code followed by a fresh session. When that fails, check that your terminal app both appears and is switched on under **System Settings > Privacy & Security > Screen Recording**. Computer use covers Pro, Max, and Ultra plans, with Team and Enterprise in public beta.